Claude for M365, which works inside Office apps such as Excel and PowerPoint, proceeds in steps. It hands one step to Office, for example a recalculation, a large read or a big slide edit, and then waits until Office has finished it. The reason is that Office runs one step at a time. During the period when Office is busy with that step, other actions can stall as well.